Running `claude auth login` in the shell signs a user in to Claude Code again, and it is the step to take when a session blocked on required organization settings repeatedly reports a sign-in verification problem. Before that, a retry by the dialog or a rerun of the command is the first thing to try. This guidance covers the messages `couldn't verify your sign-in with Anthropic yet` and `still loading`, with the fresh sign-in meant for the former.